A federation rule's target is recorded differently for each `target_type` in the Claude API compliance feed (`GET /v1/compliance/activities`). For "oauth_app", and only then, the app's tagged ID ("clid_...") appears in `oauth_app_id`. For "user" there is no fixed ID, since the user is found by token-claim lookup, and the rule attribute whose value resolves the user is named in `target_lookup_attr`, a field exclusive to user rules. A service account's tagged ID ("svac_...") goes in `target_id`, which user and OAuth app rules omit. All three fields belong to `platform_federation_rule_created`.